Claude Platform on AWS and Claude Models on Google Cloud (Anthropic managed) offer a single route to turning off Anthropic Human Review, the process in which approved Anthropic reviewers can examine automated safety findings. That route is Enterprise Frontier Safeguards (EFS), which lets an organization bring its own storage and do its own review. Workspaces that use EFS always have Anthropic Human Review off.